**Design note: storing the subject of a Managed Agents session error**

An error log is more useful when each record says which resource was affected. In the Claude API's beta Managed Agents sessions, several `session.error` types carry identifying fields in addition to `message` and `retry_status`, and the fields differ by family.

*Credentials.* `credential_host_unreachable_error` carries two strings: `credential_id` for the affected credential and `vault_id` for the vault containing it. The error arises when an `environment_variable` credential's `auth.networking.allowed_hosts` includes a host that the environment's network policy does not permit.

*Repositories.* `repository_authentication_error`, `repository_forbidden_error`, `repository_not_found_error`, `repository_checkout_error` and `repository_clone_error` each have `repository_url`, typed as string or null. For the authentication error, it gives the URL of the repository that could not be cloned, with null meaning that the repository could not be identified.

*Images and documents.* `media_download_failed_error`, `media_processing_failed_error`, `image_dimensions_too_large_error` and `file_not_found_error` each have `event_id` and `content_index`, both nullable. For the download error, `event_id` is the `id` of the event whose `content` contains the block, `content_index` counts from zero within that `content`, and each is null when unknown.

This Python helper picks those fields from a parsed `error` object:

```python
SUBJECT_FIELDS = ("credential_id", "vault_id", "repository_url",
                  "event_id", "content_index")

def subject(error):
    return {k: error[k] for k in SUBJECT_FIELDS if k in error}
```

The test is for key presence, not truthiness. A `content_index` of 0 is a valid position (the first block), and a null value should be stored as null.